**Do I need to hash the ZDR eligibility file to spot edits?**

*My plan was to pull Anthropic's whole eligibility list and compare checksums, in case companies get slipped in or out of the same file.*

Comparing IDs is enough. Anthropic can add companies to the zero data retention (ZDR) eligibility list and remove them, and every such change comes out as a new version with its own ID. To check, repeat the first request you make when downloading the list with the API, then compare the ID with the one you're holding. A matching ID means there's nothing new to fetch. When the ID is different, download the new file and use it for the end customers you haven't yet marked as eligible on their user profiles.